Epic is the healthcare technology company behind MyChart. According to Anthropic's customer Q&A with Epic, over 195 million patients around the world use MyChart to access lab results, schedule appointments, communicate with their doctors, and more. Anthropic's customer page classifies Epic as a large company in the healthcare industry, located in North America, and names Claude Code as the Anthropic product it uses.